**"Wrong Sample Rate in FFmpeg"**

"Wrong Sample Rate in FFmpeg" is a common issue described in the Zoom plugin's raw audio capture guide for the Zoom Video SDK on Windows. The guide warns that it comes from assuming 44100 Hz when the raw audio uses 32000 Hz. The fix is to give FFmpeg or FFplay the correct rate with `-ar`, the sample rate flag.

```cmd
ffplay -ar 32000 ...  # Not 44100!
```